The `auth` block under `inference.credentials.assertion` describes how a self-hosted Claude Managed Agents server authenticates to the HTTP callback that returns signed assertions for the `oauth_exchange` supplier. Its `type` is required and is `mtls` or `bearer_file`. `mtls` needs `cert_file` and `key_file`, the paths of the client certificate and its private key. `bearer_file` needs `token_file`, the path of a file holding the bearer token. The optional `ca_file` is a PEM file of certificate authorities trusted for the callback.

```yaml
inference:
  credentials:
    assertion:
      auth:
        type: mtls
        cert_file: /path/to/client.crt
        key_file: /path/to/client.key
        ca_file: /path/to/callback-ca.pem
```